Anthropic's forward deployed engineering (FDE) playbook, published December 7, 2026 as a Notes from the Field article by Abby Sticha, includes a readiness checklist that asks whether an agent use case is ready to build. It covers systems and environments, process knowledge, data access, people, and security and compliance. The FDE team reports that, in its experience, most of a build's schedule risk sits in this list. Its suggestion is to begin access requests, environment provisioning, and security and architecture reviews on day one, because these often depend on other teams and can outlast the build itself.